**Giving a slow AWS sign-in more time in Claude Code**

A browser-based SSO sign-in with MFA, launched through a wrapper such as `aws-vault`, can outlast the 60 seconds that Claude Code grants to AWS credential resolution on Amazon Bedrock. The request then fails with `AWS default-chain credential resolve timed out`. If the interactive step really needs the extra time, increase the limit. The variable for this counts milliseconds, so three minutes is written as `180000`:

```powershell
$env:CLAUDE_CODE_AWS_CHAIN_RESOLVE_TIMEOUT_MS = "180000"
```